A typography studio's Claude agent has to install font-processing libraries and pull code from public repositories, and it has no use for the rest of the internet. Where should its tools run?

In the Anthropic Terraform provider (beta), `anthropic_beta_environment` describes the isolated cloud container for a Claude Managed Agents agent's tools. Network settings nest under `config.cloud.networking`:

```hcl
resource "anthropic_beta_environment" "sandbox" {
  name = "quickstart"

  config = {
    cloud = {
      networking = {
        limited = {
          allow_package_managers = true
        }
      }
    }
  }
}
```

With limited networking and package managers allowed, the container reaches package registries and code hosts only. The studio should know one side effect: the limit also applies to the agent's web search and web fetch tools. With no `allowed_hosts` set, they return no search results or pages.